**Worked example: flagging hardcoded credentials with a hookify rule**

Hookify is a Claude Code plugin in Anthropic's claude-plugins-official repository. Its rules are markdown files whose YAML frontmatter says what to watch for and whose body is the message to show. The hookify README includes this rule:

```markdown
---
name: api-key-in-typescript
enabled: true
event: file
conditions:
  - field: file_path
    operator: regex_match
    pattern: \.tsx?$
  - field: new_text
    operator: regex_match
    pattern: (API_KEY|SECRET|TOKEN)\s*=\s*["']
---

🔐 **Hardcoded credential in TypeScript!**

Use environment variables instead of hardcoded values.
```

The `conditions` list lets the rule examine two fields at once. Each entry names a `field` to inspect, an `operator` that sets the kind of comparison, and a `pattern`. The first entry selects TypeScript files by path. The second looks in the added text for `API_KEY`, `SECRET` or `TOKEN` followed by an equals sign and a quote mark. Every condition has to match, so the same assignment in a file with another extension does not trigger the rule.

The choice of field matters. `file_path` is the path of the file being edited, and `new_text` is the content being added by Edit or Write. File events offer two more fields: `old_text`, the content being replaced, which applies to Edit only, and `content`, the file content, which applies to Write only.

If a pattern fails to match, the README suggests trying it in Python:

```bash
python3 -c "import re; print(re.search(r'pattern', 'text'))"
```

It also recommends leaving patterns unquoted in YAML, as both are above, to avoid escaping issues, and beginning with something simple before adding complexity.